**Some Rust snippets call `create(params)` and others call `create(&params)`. Is one of them a typo?**

Both are valid. In the Anthropic Rust SDK (in beta), `client.messages().create()` sends a message to Claude and accepts the `MessageCreateParams` by value or by reference. For a one-off request, passing by value is enough:

```rust
let message = client.messages().create(params).await?;
```

Pass `&params` when you still need the parameters afterward. A multi-turn conversation is the typical case: the first call borrows them, and the same params are then extended and sent again.

```rust
let reply = client.messages().create(&params).await?;
let params = params
    .add_message(reply)
    .add_message(MessageParam::user("Tell me more."));
let reply = client.messages().create(&params).await?;
```